The `notebook-review` command in the GitHub repository anthropics/claude-cookbooks, which reviews Jupyter notebooks and Python scripts, specifies how Claude should lay out its findings. The instruction in `.claude/commands/notebook-review.md` reads:

```markdown
Provide a clear summary with:
- ✅ What looks good
- ⚠️ Suggestions for improvement
- ❌ Critical issues that must be fixed
```

Each of the three categories is paired with its own symbol.